To let the agent work on files stored on a Windows file share, map the share to a drive letter first. Claude Desktop on third-party (3P) does not support raw UNC paths like `\\server\share` as workspace folders, the folders that a user attaches to a session. Once the share has a letter, for example `Z:\`, it is a mapped network drive, and the folder picker lets the user attach it.